The `references/` folder of Anthropic's instrument-data-to-allotrope skill (bio-research plugin) includes four documents about producing Allotrope Simple Model (ASM) output:

- `supported_instruments.md`: the full instrument list with Vendor enums.
- `asm_schema_overview.md`: an ASM structure reference, which also holds the schema URLs for validating output with `jsonschema` when schemas are available.
- `field_classification_guide.md`: where to put different field types.
- `flattening_guide.md`: how flattening works.

```python
import jsonschema
# Schema URLs in references/asm_schema_overview.md
```